Code w/ Claude 2026 San Francisco was Anthropic's developer conference. Its program featured keynotes, demos and conversations with the teams behind Claude, and these were recorded so that they could be replayed. One of the sessions with a recording is "The capability curve", given by Alex Albert of Anthropic on May 6, 2026.